**Limiting Managed Agents session events to a time range**

When only part of a session's timeline is needed, the beta List Events endpoint of the Claude API (`GET /v1/sessions/{session_id}/events`) can filter by time, and the value it checks on each event is `processed_at`. A lower bound that includes the boundary moment is `created_at[gte]`, while one that excludes it is `created_at[gt]`. For an upper bound, `created_at[lte]` includes the boundary and `created_at[lt]` leaves it out. Each of these optional query parameters takes a date-time string, and each is matched to `processed_at` even though its name says `created_at`.